**Timeline: the last steps of a /math-proof:siege run**

In the math-proof Claude Code plugin, `/math-proof:siege` has a judge sub-agent direct rounds of worker queries on one problem, with files kept in a run directory, `DIR`. When the run's final goal was not both proved and checked twice during the rounds, its end unfolds as follows.

**Select.** This is the commit step. With the problem, its notes, the draft `DIR/proof.md`, the final round's results and the claims ledger in hand, the judge gives results with a concrete route toward the goal (a named lemma chain, a specific construction) a query at the full thinking budget: "Route: [the route]. Write the full rigorous proof."

**The commit wave returns.** Answers appear as `DIR/r3_q*.answer.md`, alongside the report of a verify query that checked the draft.

**Back up.** Under the FINALIZE BRIEF, the judge saves the incoming draft as `DIR/judge/finalize_previous_proof.md` before writing anything final.

**Assemble.** The best commit result becomes the basis of proof.md. The draft serves instead if no commit query did better or no results exist. Gaps found by the verify query are repaired where the material allows, and python3 checks each concrete computational claim relied on.

**Write.** The document states the problem's answer and the complete argument. A short "Status" section then says plainly whether the main claim is fully proved and lists remaining gaps, and a short "Other routes" section follows. The brief asks for honesty here because "a clearly-marked gap is worth more than a papered-over one."

**Reply.** In under 200 words, the judge opens with exactly "MAIN CLAIM: PROVED" or "MAIN CLAIM: NOT PROVED", adds a dash and the main claim in one clause on that line, then gives the Status paragraph. PROVED means the main result, whether proof or disproof, is complete.